A university research computing admin, Kwame, has prepared lab machines so that students can use an Anthropic API key while the machines follow the Enterprise Admin Console. He listed the organization in `allowedAdminConsoleOrgUUIDs` and deleted `forceLoginOrgUUID`. The machines run Claude Code 2.1.336 or later, as the list requires. Sessions with a key still won't start, and he has been trying different values for an old login setting left in the file.

That leftover setting is `forceLoginMethod`, and changing its value won't help. While it's set, whatever its value, Claude Code doesn't start a session that has an Anthropic API key. Kwame must remove it from the managed settings.

Once it's gone, Claude Code uses `ANTHROPIC_API_KEY`, `ANTHROPIC_AUTH_TOKEN`, or `apiKeyHelper` for a student who has never signed in or has run `claude auth logout`, unless the managed settings also set `enforceAnthropicSignIn`.